A machine drawn red at 0% because its export row is missing could be read by a meeting as a breakdown. To prevent that, a confirmed machine lacking an output or downtime row is grey, labelled "no data", left out of all averages and named below the map. Grey also marks "OEE N/A": the row exists, but overall equipment effectiveness cannot be computed because scrap or ideal cycle time was not recorded for the output. Availability still prints there, and the reason is listed. The `daily-production-report` skill in Claude for Manufacturing calls the missing-row rule "absent is not zero".